FDA-Clinical-Protocol-Template.md, part of the clinical-trial-protocol skill in Anthropic's anthropics/healthcare repository, includes example text on study discontinuation that names circumstances which may warrant termination or suspension. The list is explicitly not exhaustive. Its six items are determination of unexpected, significant, or unacceptable risk to participants; demonstration of efficacy that would warrant stopping; insufficient compliance with protocol requirements; data that are not sufficiently complete and/or evaluable; determination that the primary endpoint has been met; and determination of futility.